**`files.list` with `scope_id` in Claude Managed Agents**

`files.list` is the call for listing the artifacts of a Claude Managed Agents session, which is a single run of an agent. Passing the session's ID as `scope_id` ties the listing to that run. The artifacts themselves land in the directory `/mnt/session/outputs/`. The call has this shape, where the ellipsis stands for other arguments:

```text
files.list({scope_id: session.id, ...})
```